To see from OpenTelemetry traces how often a Claude Messages API request used a server tool, look at the tool spans: the Claude API emits one for every server tool use, under its `anthropic.messages.create` span for the request. Searching the request's own spans for a total won't work, because neither the Anthropic SDK span nor the API span has the response's server tool usage counts, such as `web_search_requests`.